**Inbound block rules for a single Zoom Phone extension**

To add an inbound block rule for one Zoom Phone extension, an integration sends POST with the extension's ID in the path. The same path lists rules with GET and deletes a rule with DELETE:

```
/phone/extension/{extensionId}/inbound_blocked/rules
```

The Zoom plugin's Phone API reference in anthropics/knowledge-work-plugins calls the GET `ListExtensionLevelInboundBlockRules`. Its POST and DELETE IDs read "Extensiont" instead of "Extension": `AddExtensiontLevelInboundBlockRules` and `DeleteExtensiontLevelInboundBlockRules`.